An IT administrator at a manufacturing firm gets tickets saying the internal training portal shows no video on some laptops. The Zoom script that the portal loads never arrives.

The Zoom plugin's web reference for the Zoom Video SDK notes that some networks and ad blockers can block the CDN domain `source.zoom.us`. In a managed environment like this one, its preferred fix is to allowlist the domain.

Mirroring or self-hosting is a fallback, to be considered only if it is permitted and the versions can be kept in sync. It means downloading the file and serving the local copy:

```bash
curl "https://source.zoom.us/videosdk/zoom-video-1.12.0.min.js" -o public/js/zoom-video-sdk.min.js
```

```html
<script src="js/zoom-video-sdk.min.js"></script>
```

If the administrator goes this way, someone has to update that copy whenever a new SDK version is released.